A cookbook publisher uses an editor agent with two helpers, one for recipes and one for photo captions. Each helper came with its own instruction package, and both authors happened to call theirs `house-style`. The contents differ. This caused no trouble until the servers were upgraded, and now no editing job will start.

Those packages are skills, and the helpers are subagents. Self-hosted Claude Managed Agents 0.20.0 began requiring unique skill names: a session can't be created if an agent and its subagents hold two different skills with the same `name`. Release 0.18.0 accepted that setup.

The publisher can rename one skill, for instance to `caption-style`, or remove one if it's redundant. Comparing the `name` values across each agent and its subagents before the maintenance window catches the clash early.